A hiring freeze leaves a ferry operator with nobody to rebuild the early link between Claude and its timetable server until autumn. The plan on file says "leave it alone", and the remaining engineer wonders whether that is safe for several months.

The link is an MCP tunnel in Claude Enterprise whose page shows "This is a beta tunnel". A research preview tunnel keeps working, but its server certificate expires after 90 days. Until the tunnel is replaced, someone has to check that certificate renewal runs, on Helm or on Docker Compose, whichever the install uses.

The engineer amends the plan to include that renewal check. The old install's chart still stays untouched, because with Argo CD or `helm template` nothing stops chart 3 from replacing the install.